When webhooks, scheduled tasks, and background jobs each call an agent directly, simultaneous events can launch competing periods of work, called runs, and a crash can make an event disappear altogether. The fix described in Anthropic's "Building always-on agents" is to have everything that produces events write to one durable list instead. A single worker then picks events up from that list and starts runs, with none lost or duplicated. This primitive of always-on agents is called the event inbox.